**`url` versus inline `content` for Claude for M365 skills**

An entry in the `skills` array that a bootstrap endpoint returns to Claude for M365 (the Claude Office add-ins on third-party platform deployments) can carry a skill as inline `content` or point to a file with `url`. For large skills, choose `url`. Inline `content` travels inside the bootstrap response, so it counts toward the 10-second limit on the bootstrap call. Files referenced by `url` are downloaded after that call, and only for the skills the add-in keeps.